Semantic meeting search, summaries, recordings/transcripts and tool invocation are handled by the `zoom-mcp` skill in the Zoom plugin in Anthropic's knowledge-work-plugins repository. Because the MCP (Model Context Protocol) server requires a user OAuth token, the `zoom-oauth` skill comes before it in the chain. In the plugin's "APIs vs MCP Routing" guide, this sequence of `zoom-oauth` followed by `zoom-mcp` is Pattern B, MCP-first AI tool workflows.